Carrier Reseller is a group of four Zoom Phone endpoints in the granular OAuth scopes reference of the Zoom plugin, a partner-built Claude plugin in anthropics/knowledge-work-plugins. List phone numbers uses `phone:read:list_carrier_numbers`, Create phone numbers uses `phone:write:carrier_number`, Activate phone numbers uses `phone:update:carrier_number`, and Delete a phone number uses `phone:delete:carrier_number`. Each scope is given with an `:admin` or `:master` suffix.